**`thinking_modified`**

`thinking_modified` is a separate 400 error on the Claude API, worded "cannot be modified". It occurs when the text of a replayed `thinking` block differs from what the API returned, for instance because it was truncated, summarized or re-wrapped. It concerns the block's own text, whereas the preserved thinking prefix check concerns the conversation before the block. Stores that trim or reformat thinking text are the usual cause. Store and replay thinking blocks byte for byte.